`mcpWriteToolsAlwaysAllowEnabled` is a boolean managed-configuration key of Claude Desktop on 3P (third-party deployments), available since 19.9903.0 and named "Allow persistent approvals for write tools" in the app. It lets people choose "Always allow" for MCP tools that are not marked read-only. The key depends on another one: while `mcpPersistentAlwaysAllowEnabled`, which offers the persistent approval options in the first place, is off, this setting does nothing.